**Our organization has been verified for Claude Mythos, and I'm the one wiring it up. What do I type for the model name, and how much can these models take in and write out?**

Use the alias, the short model ID for the version you want. On the Claude API, Claude Mythos 5.2 is `claude-mythos-5-2`, Claude Mythos 5.1 is `claude-mythos-5-1`, and Claude Mythos 5 is `claude-mythos-5`. Size doesn't separate them: each has a 1M-token context window and can produce up to 128K output tokens. All three are Active for verified organizations only, so the aliases apply to an organization like yours. None of them has a dated full ID listed, so copy the alias exactly as written.